# One span size setting for a multi-language Claude codebase

A team with services in several languages wants every Anthropic SDK client to cap Full content OpenTelemetry spans (those with prompts and responses) at the same size. Each service changes one option. The C# service sets `Traces.MaxContentBytes`. The Java, PHP, and TypeScript services set `traces.maxContentBytes`. The Go service uses `option.WithOpenTelemetryTracesMaxContentBytes()`. These are language-specific spellings of a single SDK option:

```text
traces.max_content_bytes
```